When a task demands the most thorough analysis and deepest reasoning Claude can offer, there is a setting under which the output token limit is the only thing restraining token use. It can be requested on Claude 4.7 and later models, and beyond those only on Claude Sonnet 4.6, Claude Opus 4.6 and Claude Mythos Preview. The setting is the `max` level of the effort parameter on Claude Platform.